Vaults in Claude Managed Agents are not eligible for HIPAA. A vault is the collection of third-party credentials associated with an end user, referenced by ID when a session is created, and the feature is in beta. The HIPAA ineligibility is not particular to vaults: it applies to all Managed Agents sub-features.